**Do I need to rename `max_completion_tokens` for Claude? And can I keep ending output on a blank line with `stop`?**

No rename is needed: Claude's OpenAI SDK compatibility layer fully supports both `max_completion_tokens` and `max_tokens` for setting output length. `stream` and `stream_options` are fully supported as well.

Your stop sequence needs another look. The `stop` field works for all non-whitespace sequences, and a blank line is whitespace, so choose a visible marker. Remember too that `model` must be a Claude model name. In Python:

```python
response = client.chat.completions.create(
    model="claude-opus-5-6",
    messages=[{"role": "user", "content": "List three rivers, then write END."}],
    max_completion_tokens=500,
    stop=["END"],
)
```